**Guardrails in Claude Code must be deterministic**

Pressure, long sessions, ambiguous situations and prompt injections hidden in files that a task touches can each lead Claude to break a prompted rule it usually obeys. Anthropic gave that warning in "Steering Claude Code" (June 18, 2026) and concluded that writing a prohibition into CLAUDE.md does not suffice when an action absolutely must not occur. Such a case needs deterministic enforcement, which in Claude Code comes from hooks and permissions.